**Questions and Answers on Building a First Skill for Claude**

The answers below follow Anthropic's "Complete Guide to Building Skills for Claude."

*What does a builder actually produce?*
The product is a simple folder. It packages a set of instructions, and those instructions teach Claude how to handle specific tasks or workflows. Anthropic's guide calls this package a skill.

*How long does a first skill take?*
The guide tells readers to expect about 15-30 minutes. That estimate covers both building and testing a first working skill, and it assumes that the builder uses the skill-creator.

*What does the guide say a reader can do after finishing it?*
Its claim is specific: "By the end, you'll be able to build a functional skill in a single sitting."

*Does someone who is already building an MCP integration have a use for skills?*
The guide says so. For those building MCP integrations, it describes skills as another layer, one that helps convert raw tool access into workflows that are reliable and optimized.

*What kind of task suits a skill?*
Repeatable workflows are the cases where the guide considers skills powerful. Research conducted with a consistent methodology is one of its examples, and frontend designs generated from specs are another.